A green status light on the wall display of a ride-dispatch company means "nobody at Anthropic looked at our Claude API messages in the last five minutes". A developer refreshes it constantly from the activity records and trusts the color.

The light promises more than the data supports. It is fed by Access Transparency, whose `anthropic_access` events record human views and whose `cmek_preserve` events record content preserved beyond standard retention. Both are delivered to the Compliance API feed within 2 business days of the access or preservation that they record. A view that happened a moment ago might therefore not be in the feed yet, and the feed should not be treated as a real-time alerting channel. The developer replaces the light with a periodic report and marks the most recent 2 business days as possibly incomplete.